**How to check a `bedrock-runtime` SDK client before relying on user profile attribution**

Use these steps if your application reaches Claude on Amazon Bedrock (`bedrock-runtime`) through an Anthropic SDK and you want each request attributed to an end customer by a user profile ID.

**1. Find the client for your language.**

| Language | Client |
|---|---|
| Python | `AnthropicBedrock` |
| C# | `AnthropicBedrockClient` |
| Go | `bedrock.WithLoadDefaultConfig()` |
| Java | `BedrockBackend` |
| PHP | `Bedrock\Client` |
| Ruby | `Anthropic::BedrockClient` |
| Rust | `bedrock::Client` |

Do not substitute the SDK client for the Claude API. It sends the ID in the `anthropic-user-profile-id` header, which Amazon Bedrock ignores. A request with the ID only in that header is unattributed, and an error may never tell you so.

**2. Check the version.** The latest version accepts the ID the same way as the client for Claude in Amazon Bedrock (`bedrock-mantle`), which places it in the body as a top-level `user_profile_id` field. With an earlier version, the request stays unattributed unless you add the ID yourself.

**3. Look at your models before upgrading.** Some models need an earlier SDK version. Confirm which ones do before you move to the latest release.

**4. Sort your request types.** On `bedrock-runtime`, user profiles work with the Messages API, `InvokeModel`, and `Converse`, streaming included. They also work on `bedrock-mantle`. Batch inference jobs must not carry the ID, and a request without the ID isn't attributed to any end customer.

**5. Make the edits.** Claude Code's `/claude-api user-profiles` subcommand can add user profiles to your code, with each ID placed where the cloud platform expects it. You still link accounts, projects, and organizations yourself, because the subcommand doesn't.